**Fast mode only makes output tokens pricier, right? My prompts are mostly cached, so I figure I'm fine.**

The surcharge reaches cached tokens too. Under the October 16, 2026 list prices used in the Claude Cookbook's latency optimization notebook, fast mode on the Claude API multiplies all four token rates by 2.0: input, cache write, cache read and output. Fast mode is the beta `fast-mode-2026-02-01`, and among Opus 5.5, Sonnet 5.5 and Haiku 5.5 it runs on Claude Opus 5.5 alone.

For Opus 5.5, per million tokens, that takes input from $4.00 to $8.00, cache writes from $5.00 to $10.00, cache reads from $0.20 to $0.40, and output from $20.00 to $40.00. A given set of token counts therefore costs twice as much, however much of the prompt came from the cache.